Developers don't write code for challenges, attestation or token renewal when their iOS or macOS app authenticates to the Claude API with App Attest. On first use of Claude on a given device, a challenge is fetched from Anthropic, Apple's `DCAppAttestService` attests the device, and the verified result is traded for an access token. Replacement tokens are fetched as each one expires. All of this is handled by the beta Swift package named Claude for Foundation Models.